**How far pre-publication test results carry over**

A developer who sees an MCP server behave correctly in Claude before publishing can expect that behavior to continue after publication. Features that depend on reading the directory listing, and features that only some organizations have, fall outside that expectation. The results carry over because directory connectors share a runtime with the URL-added test version, called a custom connector. That shared runtime has exceptions for skill scanning, file transfers, and MCP Apps.